"It matches on the examples you built it with. What about data it has never seen?" A finance controller put that question to the team that had rebuilt her invoicing system.

The Code Modernization plugin for Claude Code answers it with the fresh-input check in `/code-modernization:modernize-verify`. Claude invents inputs that development did not use. It must invent enough that **at least 10 remain** after the ones the legacy system refuses are left out, so refused inputs do not count toward the ten.

The command says what the inputs should contain. They take the edge cases that the business rules or the deltas mention. To those Claude adds boundaries (zero, one either side of a threshold, the largest size), empty and huge values, and unusual order. For a discount that starts at some amount, that means inputs just below and just above it.